**Q: We'd like to save the fallback credit tokens from blocked Claude Fable 5 calls and replay those prompts overnight from a separate workspace. Will the tokens still work?**

No, that plan fails on both timing and workspace. A `fallback_credit_token`, returned in `stop_details` when a safety classifier blocks a Claude Fable 5 request with a billable cached prefix, is valid only on Claude Opus 4.8 requests. Those requests must occur within 5 minutes of the blocked Fable 5 request, and they must originate from the same organization and the same workspace. An overnight replay misses the time window, and a different workspace is not accepted. To get the cached prefix billed at the cache-read rate, retry on Opus 4.8 right away from the workspace that sent the original request.